Narrowing Zoom events down to one meeting takes extra work for three subscription types, because they cover a whole account. With webhooks and with WebSockets, the handler filters incoming events by meeting ID; with the Reports API, the meeting ID goes into the query. This is how the event-subscription guide in the partner-built Zoom plugin for Claude supports its point that most Zoom subscriptions are account-level, not meeting-specific.